An organization owner let staff experiment with homemade Claude add-ons during a pilot. The pilot is over, he wants to stop new ones from appearing, and he assumes that doing so will also clear out the old ones.

The Claude for Government switch is **Let members add their own plugins**, under **Integrations** on the admin portal's **Config** page. It is off by default. When on, it lets members upload plugin files or have Claude create a plugin for them. Turning it off stops that, but plugins that members uploaded or created earlier stay installed, so his assumption is wrong. While off, the switch also narrows **Plugin sources** in Claude Code: under **Any source**, members cannot add their own marketplace, a place to install plugins from, out of a file or folder on their machine. It applies to Claude Desktop 1.37937.0 or later and Claude Code.